**What happens to a Legacy ZDR workspace if I attach my Cloud Storage bucket to it over the Admin API?**

It changes programs. When a workspace is on Legacy Zero Data Retention (ZDR), an Admin API request that attaches your customer-owned bucket moves it to Enterprise Frontier Safeguards (EFS), which is in beta. The attach is an update to `POST /v1/organizations/workspaces/{workspace_id}` with `inference_data_privacy.safeguards_storage` set to type `external`.

The move can be refused. If the request fails, read its `message`. When it says the workspace can't move to your own storage, create a new workspace with the bucket attached from the start, by sending the same `inference_data_privacy` settings in a Create Workspace request.